# Questions and answers: when does a Claude Code configuration change start and stop applying?

**Do I have to restart Claude Code after editing `settings.json`?**
No. The running session picks up the edit once a brief file-stability delay has passed.

**What if the file didn't exist when I started the session?**
The change still applies, whether you created only the file or the project's whole `.claude/` folder mid-session. Versions before v2.1.257 were different: they didn't detect edits inside a `.claude/` folder that was created after the session started.

**I added a hook to a skill's frontmatter. Why doesn't `/hooks` list it?**
The `/hooks` command shows active hook configurations, and a skill's hook joins that list only after the skill has been invoked in the current session, by you or by Claude. Invoke the skill or ask Claude to do so, then rerun `/hooks`. A hook that is still missing points to other causes, such as frontmatter that failed to parse or a limit on skill hooks.

**I tested a clean configuration in PowerShell. Why does `claude` keep using the clean directory?**
The test, run from an empty directory, uses these commands:

```powershell
$env:CLAUDE_CONFIG_DIR = "$HOME/claude-clean/config"
claude --setting-sources user
```

`CLAUDE_CONFIG_DIR` tells Claude Code which directory to use in place of `~/.claude`. Set this way, it persists until the PowerShell session ends, so subsequent launches in the same window inherit it. Clear it before your next launch to return to your usual directory:

```powershell
Remove-Item Env:CLAUDE_CONFIG_DIR
```